An engineering manager sees that plugin tests on every commit cost a different amount each week, and the score chart has odd dips on nights when runs were cut short.

Three habits keep `claude plugin eval` (Claude Code v2.1.269 or later) predictable. First, quick suites that run on every change get only graders that don't call a judge model, such as a regex over the reply or a check that a tool was called, since each judge grader is a real model call. Second, where the delta against running without the plugin isn't needed, `--ablation none` runs a single arm and skips the baseline:

```bash
claude plugin eval . --ablation none
```

Third, result documents marked `partial: true` and runs with `skippedPaidGraders` stay out of any charted trend.